After the analysis of a new AI rule is finished, a deputy general counsel needs one document showing who fixes what, and by when.

The reg-gap-analysis skill in the AI Governance plugin of Anthropic's claude-for-legal repository produces this in Step 5 as a remediation plan. It opens with a work-product header that differs by the user's role. Next come the effective date, the date enforcement begins if different, and whether the regulation applies to the company as Builder, Deployer or Both.

Four sections follow. "Must-do before enforcement" and "Should-do (important but not blocking enforcement)" use the same table:

```markdown
| Gap | Fix | Owner | Due | Status |
|---|---|---|---|---|
| [gap] | [specific fix] | [name] | [date] | [ ] |
```

"Already compliant" lists the requirements where the gap is None. "Accepted gaps" records the risks the company has accepted and is not fixing.